The scores on a new set of designed proteins look strong, and a lab manager wonders whether he can order the sequences today. Under the declared use case template of the Binder Gauntlet guide, from Anthropic's anthropics/life-sciences repository, he has to wait for a review.

The template states, "Outputs are computational predictions only." A protein scientist reviews every panel, the set of designs that a session produces, before any sequence is ordered, expressed or tested. That review includes sequence searches against known proteins and a check with a structure predictor that was not used in the session.

Even after review, a high score does not show that a design binds. The template says binding is established only by the organisation's own assays or a contract laboratory's assays, never by the model's scores.